**Years of tool-use habit tell me to prune dangling tool calls before resending history. Should my sanitizer also clean up after a model takeover?**

Switch the sanitizer off for these turns. Under Resumable Messages, in beta on the Claude API with the `resumption-2026-10-08` header, a `fallback` block shows where another model took over a refused turn. Everything complete goes back exactly as received, including tool calls that have no result and text that the other model started again. The API handles the dangling calls itself: it skips each tool call with no result that sits before a `fallback` block within the same `assistant` message. Your remaining jobs are to avoid executing those skipped calls, to hide the superseded text from your display only, and to keep sending the beta header.